A founder who has not yet spent resources on building needs solid evidence for two claims. The first is that the problem is real, and the second is that the planned solution deals with it effectively. Gathering that evidence ahead of the build is what Anthropic's Founder's Playbook, a guide to building an AI-native startup, calls research-oriented validation, and the guide names it the main goal of the Idea stage.